I gave my agent no `read` tool because it only uses a memory store. My understanding is that Claude Managed Agents on Amazon Bedrock allows this, but that adding an S3 mount would break session creation. Is that right?

Yes, that matches the rule. On Amazon Bedrock, `memory_store` is the one sandbox resource type exempt from the `read` tool requirement. For every other type, including `s3_mount` and `s3_object`, the session's agent must have the `read` tool enabled. If it does not, the create-session request (`POST /anthropic/v1/sessions`) fails with a 400 error. Before you add the S3 mount to a new session, make sure that the agent has `read` turned on.